Throughout a session, a genealogy assistant jots findings into local note files and tidies away stale ones. Its developer wants control over how often those notes are saved back and whether the tidying reaches the permanent copy.

`EnvironmentWorker`, the Python, TypeScript, and Go helper for self-hosted sandboxes in Claude Managed Agents (beta on the Claude API and Claude Platform on AWS), has an option for each question about attached memory stores:

* `memory_sync_interval` (TypeScript: `memorySyncIntervalMs`; Go: `MemorySyncInterval`) is the minimum gap between two syncs during a running session, 15 seconds by default.
* `memory_sync_deletions` (TypeScript: `memorySyncDeletions`; Go: `MemorySyncDeletions`) decides whether files that the agent deletes locally are deleted from the store too.

No timer drives the interval. The worker checks it after each call to a tool that runs in your sandbox, so the real gap between syncs can be longer than the setting.